Across continuous integration (CI), IDEs and AI agents, Claude powers the AI features of one code verification vendor, as that vendor's listing in Anthropic's "Powered by Claude" directory states. The vendor is Sonar. Developers who need quality, reliability and security issues in their code detected and fixed automatically get that AI code verification through its platform, which is named SonarQube.